**I want the cheapest, fastest setup on Claude Haiku 5.5. Can I just put everything, including my research agent, on `low` effort?**

For part of your traffic, yes. Among the effort levels (set with `output_config.effort` in the Messages API to control token spending), `low` costs the least and responds the fastest on Claude Haiku 5.5. It is a good match for chat, brief tool tasks, and simple requests sent in large numbers.

The agent is where it can hurt. Given a long agent prompt, Claude Haiku 5.5 at `low` is more prone to leave out a search, end the task too soon, or pass over a check. Longer agent tasks are better served by `high` on this model.